Pointing Enterprise Frontier Safeguards at a particular bucket or encryption key on Google Cloud's Agent Platform is not something a project owner completes alone, because Anthropic has to approve the setting. The resources involved are Cloud Storage buckets and Cloud KMS keys, chosen for a project. From November 24, 2026, they were set through the data controls API, which was released in beta.